`data` is the array of rows in a response from `GET /v1/organizations/analytics/usage`, an endpoint of the beta Usage and Cost Analytics API. Beside it are `has_more`, the `next_page` token and the `data_refreshed_at` timestamp. Every row includes a `usage` object shaped like this:

```json
"usage": {
  "uncached_input_tokens": 1284500,
  "cache_creation": {
    "ephemeral_1h_input_tokens": 0,
    "ephemeral_5m_input_tokens": 215300
  },
  "cache_read_input_tokens": 3200000,
  "output_tokens": 891000,
  "total_tokens": 5590800,
  "server_tool_use": {
    "web_search_requests": 12
  },
  "requests": 4210
}
```